A legal-tech team is mocking up a progress screen for the question "which of these 300 contracts have a change-of-control clause?" They need to know what a normal, successful job emits, and in what order.

With Claude Managed Agents (beta), the agent can answer by starting a workflow run, the background execution of a program it wrote to direct many agents. The session's event stream typically shows:

1. `workflow_run.created`, naming the run and listing its `phases`, followed by `workflow_run.status_running`.
2. Phase events marking each phase, plus a `session.thread_created` carrying the run's `workflow_run_id` for each thread the run creates.
3. `workflow_run.status_ended` with `result: {"type": "completed"}`.
4. The agent's answer, such as "41 of the 300 contracts have one," and `session.status_idle` with `end_turn`.

The answer comes after the run's end event, so the screen should wait for the fourth step before showing the final reply.